`$.store.get` followed by `$.store.set` is not an atomic operation in a Claude Code mod. `$.store` holds the values a mod saves, and local sessions on one machine running that mod share it. When two of those sessions each read a value, change it, and write it back, they race, and whichever writes second replaces the first write. This pair of calls can therefore lose an update:

```javascript
const saved = Number((await $.store.get('count')) ?? 0)
await $.store.set('count', saved + 1)
```